Claude Code agents run by default under the identity of the developer who oversees them. The agent acts inside that developer's session, and most logs outside Claude Code show only the developer's name. Anthropic's "The enterprise guide to securing coding agents" (November 23, 2026) notes that in an incident, an organization may need to distinguish agent actions from developer actions so that it can respond appropriately.